**Q: Chat, Claude Cowork, Claude Code. What's each one for?**

A: Austin Lau, Anthropic's growth marketing lead, offered a framework in his June 3, 2026 article on getting started with Claude Cowork. Chat is for answers, brainstorming and thinking out loud: you upload a file, paste some text or describe what's going on, and you get an answer. Claude Cowork, in the Claude desktop app, is for delegating work, so you describe an outcome and come back to the finished result. Claude Code is made for developers building and shipping software, and Lau's advice is to start there if your work lives in code.